An eyewear retailer inherited a working shopping assistant from a contractor. The new maintainer has two jobs: find out how the assistant differs from a proven design, and teach it to answer return questions. Starting over is off the table.

The Claude Code plugin in Claude for commerce, the open-source blueprint for shopping and merchant agents, has two commands that act on an agent that already exists.

`/review-commerce-agent` handles the first job. It maps an agent you already run, compares it with the blueprint's reference implementation, and converts the parts you pick.

`/add-commerce-flow` handles the second. It extends an existing agent by one flow, copying that flow's skill, wiring the tools the skill calls, and writing the flow's first eval cases.

The plugin's other two commands do different work: `/scaffold-commerce-agent` scaffolds new agents, and `/author-commerce-evals` builds an eval suite.